# Decision guide: which control fits which Claude Desktop v19.56994.1 behavior

Claude Desktop v19.56994.1 (2026-12-22) brought several new behaviors to third-party (3P) deployments. The right control depends on who wants the change.

**HTML files should not run scripts in the Code tab.** The Files pane began opening HTML files as a preview that runs their scripts.
- One user: turn it off in the pane's menu.
- Admin, files on SSH hosts or in WSL: `disableRemotePreviewScripts` keeps the scripts off.
- Admin, local files: `disableNonessentialServices` turns off the previews.

**Claude should not read earlier chats.** The release let Claude read an earlier chat when the user refers to it.
- One user: turn off "Search and reference chats" in Settings.
- Admin: add `mcp__session_info__list_sessions` and `mcp__session_info__read_transcript` to `disabledBuiltinTools`. Projects' main chats are turned off along with the search.

**Experimental betas should stay off.** Claude Code's tool search and other experimental betas were switched on for Amazon Bedrock and Vertex AI where the base URL points at Amazon's or Google's own host, such as a VPC endpoint. That is the same behavior as without a base URL. Set `toolSearchEnabled` to `false` to turn them off, bearing in mind that on Bedrock the change also shortened long pauses.

**Hooks should be set centrally.** Local Code sessions began to apply the hooks and restrictions saved in the Admin Console's Claude Code settings, unless a computer's own Claude Code managed settings keep them out. Choosing `allowManagedHooksOnly` in the console stops the hooks of plugins from Claude Desktop, so any that are still wanted have to be added to the console.